A release engineer's Claude Code plugin includes a monitor that watches deployment status. His script looks up `$CLAUDE_PLUGIN_DATA` in its environment to find a cache folder and gets nothing, although the same line works in the plugin's hook scripts.

Monitors differ from hooks here. Claude Code resolves `${...}` path variables such as `${CLAUDE_PLUGIN_ROOT}` (the plugin's installed location) anywhere in a monitor's `command`, but it doesn't export them to the monitor process. The fix is to write the paths into the `command` text and hand them to the script as arguments, each wrapped in double quotes so that a path with spaces stays one word:

```text
"${CLAUDE_PLUGIN_ROOT}"/scripts/watch.sh "${CLAUDE_PLUGIN_DATA}"
```

The script then reads the data directory from its first argument. Monitor processes don't receive `CLAUDE_PLUGIN_OPTION_<KEY>` option values either.